**Changing the typeface of Claude's interface**

*I'm brand new to Claude and the lettering in the app isn't comfortable for me to read. Can I swap it for something else, or am I stuck with it?*

You can swap it. The Claude app has a setting called Interface font, which changes the font of the app's interface. Open Settings > Appearance and look for it there; in the older Settings layout it is in Settings > General. Then select one of the listed fonts: Default, Anthropic Sans, System, OpenDyslexic, or Atkinson Hyperlegible Next. Whether Claude's replies use that same font is decided by a separate setting, Response font.